**Who am I supposed to contact if Anthropic can't write to our EFS bucket? Or do we just fix it quietly and let things catch up?**

Tell your Anthropic account team as soon as you notice the failure, even while you work on the fix. Enterprise Frontier Safeguards (EFS, in beta) writes Sealed Safety Data, meaning encrypted prompts, responses, and model reasoning, to a bucket in your own cloud account. Anthropic retries failed writes for a limited time, but data that never reaches the bucket gets deleted. No fallback copy goes to Anthropic-managed storage. That holds whether the bucket is on Amazon S3 or Google Cloud Storage, so catching up is possible only while the retries are still running.